Before the new term starts, the IT coordinator at a language school, Adaeze, wants a roster of everyone who belongs to the school's Claude organization. She also has an ID copied from a colleague's note and needs to check which member it refers to.

Two of the Claude API's Organization endpoints answer these questions:

```
GET /v1/organizations/users
GET /v1/organizations/users/{user_id}
```

The first is List Users, which lists the organization's members, so it produces the roster. The second is Get User, which retrieves one member of the organization by user ID. Adaeze puts the ID from the note in place of `{user_id}` to look up that single person. Both calls use the `GET` method, and they differ in whether the path ends at `users` or continues with an ID.